**Our finance lead asks the same things about Claude spend every quarter. Can smart reports in Claude Enterprise handle our own questions, and do we have to retype them each time?**

They can, and retyping isn't needed. Smart reports, which analyze a sample of a team's transcripts to show its work and costs, also answer custom questions about model usage and cost. Admins can save those questions, along with custom insights, as templates and reuse them in future reports. For a recurring request like your finance lead's, an admin could save the questions once as a template and apply it again when running the next report for a new date range.